Lena has inherited a Claude setup from a colleague who left the product team. Reading through it, she meets placeholder text she doesn't recognize, she can't tell which tools are hooked up, and her team's design software isn't the one named in the instructions.

One file in Anthropic's product-management plugin addresses all three questions: CONNECTORS.md. The plugin's README points to it directly: "If you see unfamiliar placeholders or need to check which tools are connected, see CONNECTORS.md."

The README also refers readers to CONNECTORS.md for alternative tools in each connector category. Those categories are chat, project tracker, knowledge base, design, product analytics, user feedback, and meeting transcription. Since the included design connection is Figma and Lena's team uses something else, she would open CONNECTORS.md in the plugin and look at the alternatives for design.